Optilogic, according to its Claude Marketplace listing, gives users a live digital twin of their current supply chain, meaning a working model of that network. The listing says the twin is powered by agentic AI that combines three methods: mathematical optimization, simulation and demand modeling. Decisions it is said to support run from day-to-day operational response to long-term strategies for network, transportation, inventory and production.